Participants in Felipe's retrospective app for Zoom approve it when asked, yet their screen stays on the restricted version. His code never hears that the approval went through.

A Zoom App listens for successful authorization with `zoomSdk.addEventListener('onAuthorized', ...)`, and the event carries `code` and `state`. The Guest Mode example in the Zoom plugin, part of Anthropic's knowledge-work-plugins repository, handles it like this:

```javascript
zoomSdk.addEventListener('onAuthorized', async (event) => {
  const { code, state } = event;

  await fetch('/api/auth/token', {
    method: 'POST',
    headers: { 'Content-Type': 'application/json' },
    body: JSON.stringify({ code, state })
  });

  showFullApp();
});
```

Both values are POSTed as JSON to the app's own backend, which exchanges the code for tokens. The path `/api/auth/token` is the example's sample route, so Felipe points the request at his own server's equivalent. After the request, `showFullApp()` upgrades the UI to full access.